**An older Claude Code refused inside a self-hosted runner session**

On Claude Code 2.1.347, released December 14, 2026, starting an older Claude Code inside a self-hosted runner session could be refused when the session had server-managed settings. Updating the inner copy or disabling the relevant option resolved it. A day later, 2.1.348 returned to the 2.1.346 behavior, under which server-managed settings or Anthropic-managed git mean no nested model access. Each was a breaking change to the runner's `--nested-model-access` option.